Code on the first-party Claude API that sends the beta `server-side-fallback-2026-06-01` can keep doing so as long as it passes its fallback setting as an array. Switching that setting to the string `"default"` means changing the beta to `server-side-fallback-2026-07-01`, which the string form requires and which the array form also accepts. Both values belong to the beta feature server-side `fallbacks`.